**Finding out why a Claude Code session is waiting**

A script or person checking on Claude Code sessions may need to know what is holding one up, such as a permission prompt that has not been answered. Running `claude agents --json` reports this for a waiting session. The information sits in a field called `waitingFor`, which joined the output in release 2.1.162 (June 3, 2026).